Leads from LinkedIn are arriving in large numbers at Priya's cybersecurity startup, and each one looks cheap. Her sales reps complain that few are worth a call. She suspects the forms attached to the ads, yet she is unsure what to measure.

The `linkedin-lead-gen-forms` skill, included in the LinkedIn Ads Skills by PaidSync.ai plugin for Claude, reviews and builds LinkedIn Lead Gen Forms "for lead quality, not just volume." It sets cost per lead against cost per qualified lead from the CRM, which is the comparison that matters when many cheap leads fail to qualify. It also looks at form opens and completion rate, and at a form's fields and custom questions.

Because the skill both reviews and builds, Priya can use it on her existing forms or for a new one. The listing says the skills ask for approval before any change.